Two on-call engineers at a game studio both need the secret for the same tunnel. They have an informal rule that only one person may ever look it up, out of fear that a second lookup would hand out a different value and break what the first person configured.

The rule is unnecessary. They use the Claude Admin API's Reveal Tunnel Token endpoint, `POST /v1/organizations/tunnels/{tunnel_id}/reveal_token`, to read an MCP tunnel's current connection token. Repeated calls return the same value until the token is rotated. Either engineer can call it again after losing a terminal session and will see an identical `tunnel_token`. After a rotation, an earlier copy is no longer the current value.

This endpoint is deprecated and will be removed after a migration window; `/v1/tunnels` on the Claude API supersedes it.